**Does the Claude Managed Agents event stream send partial text automatically? I only ever see finished `agent.message` events.**

Partial text is opt-in. On June 30, 2026, session event streams in Claude Managed Agents gained event deltas, which preview an agent message's text while it is being generated. You request them by adding the `event_deltas[]` query parameter to the stream endpoint:

```
GET /v1/sessions/{session_id}/events/stream
```

With the parameter set, the stream delivered `event_start` and `event_delta` events carrying the preview. They arrived before the complete `agent.message` event, which still followed with the full message. If you only see the finished events, check whether your stream request includes `event_deltas[]`.